**Cache-friendly ways to vary Claude's visible tools: how many are there?**

Two Claude API features do this while preserving the prompt cache.

The tool search tool lets Claude discover tools in a large library. The schemas it finds are appended to the request instead of swapped in, which keeps the cache intact.

Mid-conversation tool changes, a beta enabled with `inline-tools-2026-09-15` or `mid-conversation-tool-changes-2026-07-01`, let your application add or remove tools between turns while the cached prefix survives. The beta is limited to supported models such as Claude Opus 5.6 and excludes Claude Sonnet 5.

Choose by who decides. Tool search is for discovery, where Claude finds what it needs on its own. Mid-conversation changes are for control, where your application declares that the tool set has changed, for example on a mode switch.